The Hebbia MCP server, as its Claude marketplace listing describes it, gives users a way to draw on their own firm's knowledge from within Claude. The listing names two uses. One is making better decisions on deals and investments. The other is running financial workflows, which the listing says extend from research through to building reports, slides and financial models.